**Multi-line input and taller trees in Claude Code mods**

Gabriel is building a Claude Code mod, code that hooks into a session, to collect release notes from teammates. A single-line field is too small for their text, and he also wants to draw a longer, formatted tree above the question dialog.

Claude Code 2.1.301 covers both needs. It added `rows` to a mod's `Input`, which gives a text field of several lines in the terminal. Enter submits the text. Shift+Enter, or a backslash before Enter, starts a new line.

The tree depends on where the mod runs. In VS Code and the desktop and mobile apps, a tree drawn above the question dialog can hold Markdown and up to 48 rows. The terminal keeps 12 plain rows, so Gabriel's terminal users do not get the Markdown or the extra height.